An executive recruiter dislikes search forms with dozens of filters. She wants to say what kind of person she needs, collect the names somewhere, get a way to reach them, and check again next month for anyone new.

The Specter plugin for Claude supports that sequence, according to its marketplace listing. Users describe what they are looking for in plain English. Within the same conversation, they can find contact details, build lists of companies and people, and revisit saved searches to discover new matches. For the recruiter, that means typing a description of the candidate, putting the people she likes on a list, and finding their contact details. Later she can return to a saved search to see which new matches have appeared. Specter says all of this takes place within the conversation.